The `server/discover` probe, used for backward compatibility in the Model Context Protocol (MCP) stdio transport (specification 2026-07-28), has three possible outcomes. A `DiscoverResult` shows that the server is modern, meaning it uses per-request metadata. A recognized modern JSON-RPC error such as `UnsupportedProtocolVersionError` shows a modern server that does not support the requested version. Any other error, or no response within a reasonable timeout, shows a legacy server, one that requires an `initialize` handshake.